A podcast production tool has an agent work through each episode in its own conversation. To know which files belong to which episode, the developer has been parsing the agent's replies for file names and storing them in a database table.

Claude Managed Agents can report a session's files directly. With the Claude PHP SDK, call the beta files list method and scope it to the session:

```php
$files = $client->beta->files->list(
    scopeID: 'sesn_abc123',
    betas: ['managed-agents-2026-04-01'],
);
```

`scopeID` holds the ID of the session, which is the agent conversation for that episode; `sesn_abc123` stands in for a real one. The `betas` array carries the `managed-agents-2026-04-01` beta. The files appear in `$files->data`, and each has an `id`, such as `$files->data[0]->id`, which `$client->beta->files->download()` accepts when the tool needs the file's content.